A date at the end of the ID distinguishes two of the Claude 4-series models that run in Claude Managed Agents (beta). Both belong to version 4.5: `claude-opus-4-5-20251101` and `claude-haiku-4-5-20251001`. The remaining supported 4-series models have no date in their IDs. They are `claude-sonnet-4-6` for Sonnet, and `claude-opus-4-6`, `claude-opus-4-7` and `claude-opus-4-8` for Opus.